# How to plan first, then work in an isolated git worktree

Four built-in tools of the TypeScript Agent SDK cover the sequence of planning a change, making it in isolation, and returning to where the session started.

**Step 1: plan.** `EnterPlanMode` takes an empty input, `{}`. It puts the session in plan mode, in which Claude researches and presents a plan before making changes. `ExitPlanMode` ends that mode.

**Step 2: enter a worktree.** `EnterWorktree` creates a temporary git worktree for isolated work and moves into it. Both of its inputs are optional, and a call may carry `name` or `path` but never both.

```typescript
// New worktree
const createNew = { name: "fix-login" };

// Existing worktree
const reuse = { path: ".claude/worktrees/fix-login" };
```

Supplying `path` switches into a worktree that already exists. The allowed targets depend on where the session is at that moment:

- On first entry, the target must be a registered worktree of the current repository. In a multi-repo workspace, a registered worktree of a repository nested inside it also qualifies.
- From within a worktree session, the target must be under `.claude/worktrees/` of the session's repository.

**Step 3: leave.** `ExitWorktree` exits the current worktree and restores the original working directory. Its `action` is required. With `"keep"`, the worktree and its branch stay on disk. With `"remove"`, both are deleted.

```typescript
const keepWork = { action: "keep" };
const throwAway = { action: "remove", discard_changes: true };
```

Removing a worktree that still holds uncommitted files or unmerged commits requires `discard_changes` to be `true`, as in the second input. Use `"keep"` when that work should survive.